**The Projects folder rule for Claude Desktop on 3P exports**

The **Projects** folder, by default `~/Claude/Projects`, sits in the user's Claude files folder and determines which project files a Claude Desktop on third-party (3P) export moves to a new device. A project's files move only if its folder is directly inside **Projects** and holds no more than 10,000 files and folders. When a project has several folders there, only the first folder's files move. Hidden files and symbolic links don't move, and some files arrive under another name, such as `CLAUDE.md.txt`.